**One of my developers swears she uses Claude Code every day, but I searched for her in our analytics reports and she isn't there. I'm new to administering this. Did I set something up wrong?**

Start with the Claude Code version on her side. When a specific user is missing from Claude Code usage analytics, the fix is for that user to update Claude Code to the most recent version. Support for the feature begins with version 2.0.28, so earlier releases don't support it.

She can update manually by running:

```
claude update
```

Data on the Usage tab refreshes daily, which is worth remembering when you search for her again in the individual usage list. The same advice applies whether you view analytics on a Team plan, an Enterprise plan or the Claude Console.